**Ordering the steps for a fresh project**

Nothing has been deployed yet for a trivia-night question generator, and its developer wants the company's own encryption key in force from the very first call. Her draft plan reads: create the workspace, send a test request, then set up the key.

Swapping the last two steps gets her what she wants. With customer-managed encryption keys (CMEK) on Claude Platform and Claude Platform on AWS, a key attached to a workspace before its first request takes effect with that request. The order is to create the workspace, attach the key, and only then send traffic. Anthropic recommends a new workspace for this reason: in a workspace that is in use, the key can take up to a day to take effect, and data written meanwhile stays under Anthropic's key.